A university's research-computing group runs a grant-budget helper on Claude Platform and likes to try settings in a workspace, then roll them back. This week's list includes bringing their own encryption key and having staff take over review from Anthropic.

Those experiments leave a permanent change. Access Transparency records Anthropic personnel access to the data it covers, and once it's on it can't be turned off. On Claude Platform, and on Claude Models on Google Cloud (Anthropic managed), it turns on one workspace at a time when any of three things happens there: Enterprise Frontier Safeguards (EFS, in beta) is turned on, a customer-managed key is attached, or Anthropic Human Review is turned off. Attaching the key is itself permanent. Companies that offer EFS to customers get different rules, only in the organization carrying customer traffic.